"Drafted" is the second of three email buckets in the inbox-manager skill of Anthropic's Small Business plugin. It holds messages whose reply is already written and waiting for the business owner's yes, and most mail lands there. Typical contents are routine customer questions, scheduling back-and-forth, supplier confirmations and an ask the owner has answered a dozen times before. The owner's job on this bucket is to skim and approve, not to think.